**I set `maxRetries` on the Anthropic TypeScript SDK, so my Claude Managed Agents tool results are covered, aren't they?**

Anthropic's reference custom tool loop doesn't stop there. It uses `client.withOptions({ maxRetries: 10 }).beta.sessions` as `sessions`, then loops around `sessions.events.send(session.id, { events: [event] }, { signal })` with this catch block:

```typescript
if (signal.aborted || !(error instanceof Anthropic.APIError)) throw error;
const status = error.status ?? 500;
if (status === 401 || status === 403) throw error;
if (status < 500 && ![408, 409, 429].includes(status)) return;
await sleep(10_000, undefined, { signal });
```

Statuses 408, 409, 429, 5xx and a missing status wait 10 seconds and try again; `sleep` is `setTimeout` from `node:timers/promises`, and the `AbortSignal` can interrupt it. Aborts, 401, 403 and errors that aren't `Anthropic.APIError` are thrown. Other statuses below 500, such as a refusal for an archived session, are logged and the event is dropped.